# What a Claude gift subscription does to each kind of account

Redeeming a Claude gift subscription does not have one fixed result. The outcome depends on two things: the plan that the recipient holds at the moment of redemption, and the tier of the gift. The Pro and Max rows in this table apply to people who subscribe on the web.

| Current status | Gift redeemed | Result |
|---|---|---|
| New or free user | A gifted plan | The account is upgraded to that plan immediately, with full access for the gift's duration. |
| Pro (web) | Pro | The Pro subscription is extended by the gift duration. |
| Pro (web) | Max | The account is upgraded to Max for the gift duration, and Pro resumes afterward. Unused time from the Pro billing cycle is added as account credit. |
| Max (web) | A lower tier | The gift's value becomes account credit, which is applied automatically to future invoices. |
| Max (web) | The same or a higher Max tier | The Max subscription is extended or upgraded accordingly. |

Three kinds of outcome appear in these rows. A gift that matches the current plan adds time to it. A gift above the current plan raises the account to the gifted tier. A gift below a web Max subscriber's tier is turned into credit.

Account credit arises in two cases, from different origins. For a Pro subscriber who receives Max, the credit comes from the unused part of their own Pro billing cycle. For a Max subscriber who receives a lower tier, it comes from the value of the gift itself.